**My workflow finished and I'm curious how the agents were actually organized. Can I see the script from my Python Agent SDK program?**

Yes. When Claude launches a Claude Code dynamic workflow, the runtime saves the JavaScript orchestration script under your session's directory in `~/.claude/projects/`, and the Workflow tool result includes its path. Capture the path while streaming, then read the file after the run. Inside the loop over `query()` messages, for each `ToolResultBlock` named `block` in a `UserMessage`:

```python
SCRIPT_PATH_RE = re.compile(r"Script file: (.+?\.js)")

text = block.content if isinstance(block.content, str) else str(block.content)
if match := SCRIPT_PATH_RE.search(text):
    script_path = match.group(1)
```

Afterward, `Path(script_path).read_text()` returns the script. This regex comes from the Claude Cookbook example and scrapes plain text, so treat it as a demo convenience and not a stable API.